When `/clear` or a similar flow discards the transcript in the middle of a session, the CLI emits a `conversation_reset` frame. Applications built on the Claude Agent SDK for Python have been able to see that event since release 0.2.137, as a message with `session_id`, `uuid` and `new_conversation_id` fields. The message type is the `ConversationResetMessage` dataclass. Because it became a new member of the `Message` union, exhaustive matching that ends in `assert_never` has to be updated to handle it.

```python
if isinstance(msg, ConversationResetMessage):
    print(msg.session_id, msg.uuid)
```